**I'm building the "link your Claude account" button for Linked billing. If my pushed authorization request errors out, should I still send the user's browser on to the approval page?**

No. In the Linked billing flow, part of the Claude Platform OAuth beta, a failed pushed authorization request means you don't redirect the customer's browser. That request starts the approval flow in which a person with the Admin or Billing role in the customer's Claude organization approves your app.

Write the button's handler so that it checks the result of the pushed authorization request first and issues the redirect only when the request didn't fail. The same rule holds if a coding agent is implementing the flow for you.